`items.sources.guest_policy` is a read-only attribute of the `anthropic_beta_claude_tag_slack_workspaces` data source in the Anthropic Terraform provider, which is in public beta. It names the settings level that a workspace's guest policy comes from. The guest policy itself, held in `items.settings.guest_policy`, says what Claude does in a channel while a Slack guest is in it. Six read-only nested attributes represent the levels:

```
items.sources.guest_policy.default
items.sources.guest_policy.slack_channel
items.sources.guest_policy.slack_default
items.sources.guest_policy.slack_grid_channel
items.sources.guest_policy.slack_parent_channel
items.sources.guest_policy.slack_workspace
```